Refusal tracking and `max_tokens` tracking are two of the side-channel metrics available in an eval of a Claude app. A side-channel metric is something the eval runner (the script that runs the app on each input) can log per case in addition to the output-quality grade. The first records whether the model refused on that case. The second records whether the model hit the `max_tokens` limit on its output. Both are kept apart from the grade itself.